**My research agent on the Claude API now and then searches, reads and searches again without ever concluding. Each reply is short, so token limits never trigger. What am I missing?**

You're counting the wrong unit. For a loop that keeps going, limit calls. The stop is a cap on calls per task, which your own code enforces and Claude can't see. The matching signal is a last-call message: on the turn before the cap, tell the model that its next call is its last, so it answers instead of being cut off. Set the cap above what healthy tasks need and check your eval. Also check the target model first, because some Claude models read harness text inside or straight after a tool result as a possible prompt injection.